**`zoom-rest-api` and `zoom-mcp` routes in `zoom-general`**

`zoom-rest-api` is the skill that the Zoom plugin's `zoom-general` skill selects for deterministic automation, configuration or reporting with explicit request control. `zoom-mcp` is selected for AI-driven tool workflows (AI Companion/agents) over Zoom data, and `zoom-mcp/whiteboard` for AI-driven Whiteboard workflows over Zoom Whiteboard MCP. The first two are also combined: enterprise AI systems with a stable API core plus an AI tool layer use `zoom-rest-api` together with `zoom-mcp`. The plugin is partner-built and published in Anthropic's knowledge-work-plugins repository.